`www.` counts as part of the homepage hostname of a Sign in with Claude OAuth app (beta), and so does any other subdomain. Once the app is live, adding a hostname, removing it, or altering it in any way restricts sign-in to the app's test users until Anthropic approves the change. Restoring the previous hostname doesn't undo the restriction. Members of an organization-only app are an exception and can sign in during a change's review.